**How to update a Claude Code plugin and MCP configuration for version 2.1.207**

Releases 2.1.202 through 2.1.207 of Claude Code, Anthropic's terminal coding agent, changed several rules for plugins and MCP servers. These steps bring a configuration in line with them.

1. **Remove `${user_config.*}` from shell-form commands.** Version 2.1.207 began rejecting this substitution in the shell-form commands of plugin hooks, monitors and the MCP `headersHelper`. The change is a shell-injection fix.

2. **Pick the replacement that fits the component.** A hook has two options: use exec form, meaning an `args` array, or read the value from `$CLAUDE_PLUGIN_OPTION_<KEY>`. A monitor or `headersHelper` should read the value inside its script, from a config file or from the server's `env` block.

3. **Move plugin option values out of the project.** Since 2.1.207, `pluginConfigs` in the project-level `.claude/settings.json` is not read. Put the values in user settings, in settings passed with `--settings`, or in managed settings.

4. **Relocate `autoMode`.** Auto mode, one of Claude Code's permission modes, stopped reading `autoMode` from the repo-resident `.claude/settings.local.json` in that same release. Use `~/.claude/settings.json`.

5. **Check server names.** Version 2.1.205 reserved "Claude Browser" alongside "Claude Preview", ahead of a Claude Desktop pane rename. A user-configured MCP server can no longer register under either name, so rename any server that uses one.

6. **Look for a `url` without a `type`.** Such a config used to produce the misleading message "command: expected string". From 2.1.202 the error is clearer and suggests adding this line:

```json
"type": "http"
```